**Reading eligibility lists from TypeScript (beta)**

To look up eligibility lists with the Anthropic TypeScript SDK, go through the beta user profiles resource, where they are nested. The collection is served at GET /v1/user_profiles/eligibility_lists and comes back as a `BetaEligibilityListsPageCursor`; the call for it is `list`. A single entry is served at GET /v1/user_profiles/eligibility_lists/{eligibility_list_id} and comes back as a `BetaEligibilityList`; the call for it is `retrieve`. The namespace for both is `client.beta.userProfiles.eligibilityLists`.

```ts
// the collection
client.beta.userProfiles.eligibilityLists.list({ ...params })
// one eligibility list, by ID
client.beta.userProfiles.eligibilityLists.retrieve(eligibilityListID, { ...params })
```